The `earnings-preview-single` skill in S&P Global's partner-built plugin restricts what Claude may put in the HTML report. Every number, quote, source URL and MCP function call reference must come from the intermediate files in `/tmp/earnings-preview/`, not from memory of earlier conversation turns. The skill's reasoning is that earlier context may have been compressed or summarized and "WILL contain errors if relied upon." A data point absent from the files should not appear in the report.